**When a response body goes quiet after the headers arrive**

An API response can deliver its headers and then stop sending its body. In TypeScript Agent SDK sessions, Claude Code aborts such a request without any setup, whichever provider is in use. This behavior is the stream watchdog. Its idle limit comes from `CLAUDE_STREAM_IDLE_TIMEOUT_MS`, and it is disabled by giving `CLAUDE_ENABLE_STREAM_WATCHDOG` the value `0` in the `env` option of `query()`.

```typescript
options: {
  env: { ...process.env, CLAUDE_ENABLE_STREAM_WATCHDOG: "0" },
}
```